`bash`, `read`, `write`, `edit`, `glob` and `grep`, the standard file tools in Claude Managed Agents, are also how an agent works with memory stores. No dedicated memory tools exist. A memory store (public beta) is a collection of text documents that persists across sessions, and each attached store shows up in the session container at `/mnt/memory/<store-name>/`. On cloud sandboxes that directory is a FUSE mount. On self-hosted sandboxes it is a local copy that is synced with the store.